**Filling in the retention column of a feature inventory**

A developer at a recipe app keeps an internal table of every Claude Platform feature the product uses. She has just packaged the app's recipe-formatting rules and a unit-conversion script so that Claude loads them on demand. The table's column on data retention is still blank for that row.

The feature in question is Agent Skills, which package instructions, metadata and optional resources such as scripts and templates. Agent Skills are not eligible for zero data retention (ZDR). Skill data is retained according to standard policy.

Her entry therefore reads "ZDR: not eligible; Skill data retained according to standard policy." The feature's status is stable, and she records that in a separate column, since release status and ZDR eligibility are different properties of Agent Skills.